Nadia, a fitness creator, uploaded her own selfie so that a sponsor's product could be added to it. The result shows her face, yet she cannot tell whether it is good enough to turn into a video.

The QuickDesign skill gives Claude a test for this moment. When it reads the rendered `nano-banana-2` edit for a UGC ad, one meant to look like a real creator's post, it asks: "does this look like the user's selfie with a tweak, or like a fresh AI render of someone who resembles the user?" The first answer is correct. The second means the prompt was compose-style, wording that makes `nano-banana-2` render a new image inspired by the photo.

A recognizable face does not settle it, since the skill notes that compose-style output keeps identity but feels synthetic. The skill's default wording, `Edit @Image1: ...`, is meant to retain the selfie's lighting, grain and color cast.